Jurisdictions, portals, domains, subdomains, categories, subcategories, law types, authority types, issuing authorities and documents each have a matching listing tool on one legal-data server that Claude can connect to. The tool names are `list_jurisdictions`, `list_portals`, `list_domains`, `list_subdomains`, `list_categories`, `list_subcategories`, `list_law_types`, `list_authority_types`, `list_issuing_authorities` and `list_documents`. They belong to the Lawstronaut MCP, the Model Context Protocol server behind the Lawstronaut plugin in the Claude marketplace.